**Replacing `setTimeout` and `setInterval` in a Claude Code mod**

To run a function once after a delay, or repeatedly at an interval, a Claude Code mod uses the mods API object `$` in place of the familiar JavaScript timers. Milliseconds come first in the argument list, followed by the callback. The one-shot call is `$.clock.after`, the repeating call is `$.clock.every`, and calling `cancel()` on the returned timer stops it. For the current time in milliseconds, use `await $.clock.now()`.

```javascript
$.clock.after(5000, fn)   // once, after five seconds
$.clock.every(60_000, fn) // every minute
```